Artifacts, files, projects, messages, and conversations are the chat measures a Claude Enterprise organization can read per user and per day. On the Claude Code side, the measures are tool actions, lines of code, pull requests, commits, and sessions. Chat activity and Cowork sessions are reported under Chat and Cowork unified, and other Claude products are included too. Together these make up user activity in the Claude Enterprise Analytics API.